A finance analyst, Rahul, has read access to the Postgres database behind his company's Claude apps gateway and wants to compare this month's Claude Code costs with the same month last year. He sees a counter of 4200 and can't tell its unit, or how far back the numbers go.

Two gateway tables hold the figures, both in cents, so 4200 is $42. The `spend` table holds period-to-date spend counters per principal, meaning per signed-in identity. The `pooled_spend` table, present from gateway v2.1.316, holds each group's monthly spend against its pooled budget.

Both tables are retained for the number of months in `admin.spend_retention_months`, which defaults to 13. If Rahul wants a longer history, the gateway's administrator raises that setting in `gateway.yaml`.